**Q: My pymongo query works fine, but `json.dumps` won't serialize the documents when I try to return them to my Claude Managed Agent. What am I missing?**

Check the `_id` field. A raw MongoDB `ObjectId` is not JSON-serializable, and a host-side custom tool (one that your own process runs) returns its result to Claude Managed Agents as JSON text inside a `user.custom_tool_result` event. Project `_id` out of the query by passing `{"_id": 0}`:

```python
def run_find_notes(args: dict) -> dict:
    flt = {"tag": args["tag"]} if args.get("tag") else {}
    return {"notes": list(notes.find(flt, {"_id": 0}))}
```

Here `notes` is a pymongo collection. With `_id` removed, these note documents pass through `json.dumps(result)`, and the string goes into the event's `content` as a text block sent through the Anthropic Python SDK's `client.beta.sessions.events.send`.